Midway through a long reply, a data engineer named Yusuf realizes that Claude is analyzing the wrong quarter in his team's Slack channel thread. He wants it to halt now, but he spent several messages explaining the dataset and does not want to repeat them.

Claude Tag, which is Claude working inside Slack channels, has a control for this. Yusuf selects **Stop** on the working indicator at the bottom of the thread. Claude stops what it was doing and keeps the session, so the thread's context isn't lost. It then posts a line naming who stopped it.

To continue, he mentions `@Claude` in the same thread, either to have it pick up again or to give a different instruction, such as the correct quarter. This applies to channel threads only, since a DM has no **Stop** button.